A client that already pages through the Compliance API Activity Feed, reads `has_more`, `first_id`, and `last_id` from the response envelope, and bounds its queries with `created_at.gte` and `created_at.lt` can reuse that logic for Access Transparency. These mechanics are common to the whole feed, so they carry over unchanged to the records of human access by Anthropic personnel, whose activity type is `anthropic_access`.